The Airtable plugin for Claude comes with an MCP server included. Its marketplace listing on claude.com states that it "Bundles the official Airtable MCP server." The server is therefore part of the plugin package, which the same listing describes as making Claude fluent in Airtable's bases and schema, its records, and its collaboration UI.